To save pipeline minutes, the developer of a fantasy-football recap generator runs the full test suite only when the first number of a dependency's version changes. He asks whether that filter is safe for the `Anthropic` NuGet package, which the app uses to call the Claude API.

It leaves a gap. The Anthropic C# SDK generally follows SemVer, the convention under which backward-incompatible changes come with a new major version. The word "generally" matters: certain backward-incompatible changes may be released as minor versions. These are changes to library internals that are technically public but not intended or documented for external use, and changes that aren't expected to impact the vast majority of users in practice. His filter should also run the tests when the package's second number changes.